An operations coordinator at a catering company keeps a written list of what every event plan must cover. A new plan has arrived, and he wants to see which parts meet the list, how serious the gaps are and what to ask the planner next.

vouch-witness, in the Vouch plugin, evaluates a target document against a markdown checklist. Its output is a witness report with three parts: a pass/fail result for each section, a severity-weighted score, and follow-up questions.

The follow-up questions are sourced from the markdown. The coordinator's event plan is the target document, and his list, written in markdown, is the checklist. If he is setting up a new vouch project, vouch-init can produce an optional `checklist.md` witness template to start from.